Tomasz maintains a large codebase that has just moved to Claude Fable 5. Calls to the Claude API are scattered across background jobs, chat handlers and scripts, and he has been asked to make every one of them hand blocked requests to Opus 4.8. Editing them one by one from a text search looks like a long week.

Two Anthropic resources are meant for this job: the migration guide and the `claude-api` skill. Both help add Claude Fable 5 fallbacks across a codebase quickly.

Breadth matters here because the fallback is a per-request setting. No account-level or session-level switch turns it on, and a call without the configuration returns a refusal instead of retrying on Opus 4.8. While using the guide or the skill, Tomasz should check the paths that are easy to miss, such as retry buttons, message regeneration and tool-use continuations, which often construct their own requests.